A woman who screen-prints tote bags in her garage sells them through a Big Cartel shop. Visitors arrive, a few add something to the cart, and almost nobody buys. She has no marketing background and wants a way to find out what to try first.

BigCartel Sales & CRO Skills - Automations.app, a plugin listed in the Claude marketplace on claude.com, is built for this problem. Its listing says it audits a Big Cartel shop URL and turns weak traffic, carts or sales into focused conversion tests, meaning trials of specific changes intended to get more visitors to buy. The plugin includes 10 skills, and it also offers Poptin setup guidance, which is optional. She adds it with the listing's "Add to Claude" button, and the input for the audit is her shop's URL.